**Does Serena claim anything about token usage on complicated projects?**

It does. The Claude marketplace listing for Serena, an MCP server for semantic code analysis, counts token-efficient codebase interaction among the plugin's key features. It also says the toolkit exploits the relational structure of code to help Claude work effectively on complex projects. A related claim in the same listing is that Serena's retrieval and editing tools operate at the symbol level, letting Claude navigate large codebases without reading entire files. One of its named tools, `find_referencing_symbols`, deals directly with references between symbols.